An Amplitude key pair, meaning a project's API key and secret key, has no read-only option. The pair given to the Claude Tag Amplitude connector can also call Amplitude's write and user-deletion endpoints, so restrict the credential to `GET` requests. Even then, read access covers everything those APIs return for the project, including raw event export and individual users' event streams. Turn the connector on only in channels whose members may see that data.